**When someone at Cyera asks Claude about ARR, how does it know which definition the company uses?**

Cyera keeps shared context on how to interpret its data, covering what terms such as "monthly active users" or "ARR" mean, and serves it as a Claude skill. Steve Klementowski, Cyera's VP of AI, said the skill is included in every team plugin. Before anyone queries Snowflake, where the company's go-to-market and enterprise data sits, the skill fires and loads that context. Klementowski was measured about the result: "We haven't quite cracked context management in Cowork yet, but it seems to be working pretty well." Cowork refers to Claude Cowork, the agentic tool used by Cyera's employees outside R&D.